Half a year after setting up a weekly report, a salon owner's new accountant asks why staffing cost is measured against revenue instead of expenses. The owner recalls answering a question about it once but can't remember what she said.

The report-builder skill in Anthropic's Small Business plugin plans for this moment. Each report has a saved definition called a report spec, which includes a Notes field. The skill's rule is that ambiguity gets recorded in Notes, not silently resolved, and it tells Claude to write down what the owner said whenever the owner clarifies something. An example from the skill:

```
Notes:        Labor measured against revenue, not total costs (confirmed).
              AR aging is company-wide, not split by location.
```

The stated reason is that six months later, that note is the only record of why the number is calculated the way it is.